Data residency model lists differ by platform, and one model shows up on the Claude API list alone. Claude Platform on AWS names no Mythos models for `inference_geo`. Claude Models on Google Cloud (Anthropic managed) names Claude Mythos 5.2, 5.1 and 5 but stops there. The model left out of both is Claude Mythos Preview, for which choosing an inference geography is listed only on the Claude API.